A procurement tool must scan supplier websites and then update price records. Anyone can write a webpage, and its text can tell an agent to use the tools it holds, yet the product needs both reading and acting.

Three designs are recommended for Claude Managed Agents (beta):

1. **Split reading from acting.** In one multiagent session, a lead agent hands tasks to a fetcher, which reads the web, and a writer, which changes files or records.
2. **Use one narrow custom tool.** Your application runs the tool, checks its input and holds the credential.
3. **Require a person's approval.** Set `always_ask` on the powerful tool so that a person approves each call.

For the procurement tool, a single custom tool that updates one price would let the application validate each change. Agents in the split design share the sandbox, its files and vault credentials, so that design separates only their tools and conversations.